**Q: I'm new to evals. With the single-agent-loop-kit, does Claude figure out the correct answer for each test by itself?**

It drafts one, but it doesn't settle it. In the Baseline step of Anthropic's single-agent-loop-kit, Claude writes out what "done" means for each task: what should have changed in the systems and what the user must have been told. It then shows you the list, one line per task with what that task grades, asks you to correct it, and waits. The skill tells Claude not to fix an expected outcome on its own, because a wrong one scores every later change against the wrong answer. The set you agree on becomes the main metric and is recorded in `PLAN.md`.